**CodSpeed plugin for Claude: what performance data can I actually look at with it?**

Three kinds are named in the plugin's Claude marketplace listing: benchmarking results, flamegraphs, and performance comparisons. The listing's wording is that users can "Dive into benchmarking results, flamegraphs, and performance comparisons."

Benchmarking results are the measurements that come out of performance tests. A flamegraph is a visualization of profiling data that shows where a program spends its time. Performance comparisons set one group of measurements against another. The listing for the plugin, which is made by CodSpeed, names these three as part of what it calls "the all-in-one performance testing toolkit."